**Tool result clearing is on, yet my prompt never drops below the trigger, and old results vanish one at a time. What's happening?**

Async tool calls are the likely cause. On the Claude Messages API, the context editing edit `clear_tool_uses_20250919` leaves in place every async call (one answered first with `status: "running"`) and all its results, even after the call has ended. That retained content can hold the prompt over an `input_tokens` trigger, which is the default trigger. Once that happens, each new ordinary tool result can make the edit clear an older one, and every such clearing invalidates the prompt cache.

Set `clear_at_least` so that clearing happens in larger batches. The async calls and their results still stay in context.